A production planner has been asked to review how an AI-built quote arrived at its delivery promise, and she wants to know what was examined and in what sequence.

In Anthropic's Claude for Manufacturing plugin, the quote-build skill's delivery-date check has Claude work through five steps in order:

1. The work content the job adds, in setup plus run hours by work centre.
2. What is already loaded on those work centres between now and the requested date.
3. Material lead time.
4. Outside processing lead time.
5. Whether the requested date survives all four.

The first two steps compare new hours with committed hours. The third and fourth cover waits that machine capacity cannot fix: the skill says material frequently dominates and outside processing is often the real constraint. The fifth step gives the planner her verdict.